**Our cost dashboard reads token usage from the `anthropic.messages.tool_runner` span and gets nothing. Did we misconfigure it?**

Your configuration is probably fine, since that span has no usage attributes. In the Claude Python SDK's OpenTelemetry tracing (beta), `anthropic.messages.tool_runner` is an INTERNAL span with `gen_ai.operation.name=invoke_agent` that covers the whole loop between Claude and your tools. Its duration is the end-to-end latency of the question, so use it for latency.

For cost, sum its children. Each `anthropic.messages.create` span underneath carries `gen_ai.usage.input_tokens` and `gen_ai.usage.output_tokens`. A sample two-request loop on `claude-sonnet-5-5` had 397 and 484 input tokens, plus 52 and 31 output tokens. The input figure already includes cache reads and writes, so don't add the cache attributes again.